**A checklist for the token endpoint**

Lucía leads QA for a scheduling connector and needs test cases for automatic sign-ins from Claude: what gets checked, in what sequence, and which error comes back.

The flow is Enterprise Managed Auth, available on Claude Team and Enterprise plans. Claude posts a signed JWT, the identity assertion, to the connector's authorization server. After finding the customer workspace the assertion is for, the server runs ten checks in this order on every token request:

1. Issuer
2. Keys
3. Signature
4. Type
5. Audience
6. Client
7. Subject
8. Time
9. Replay
10. Resource

Two error codes cover failures of these checks. A failed `resource` parameter is rejected with `invalid_target`, and any other failure with `invalid_grant`. Lucía's tests expect `invalid_grant` for an expired assertion or a reused `jti`, and `invalid_target` when the request's `resource` parameter names an unknown server.